The output contract of `pptx-author`, a skill in Anthropic's financial-services repository that writes PowerPoint decks as files during headless managed-agent runs, has two parts. First, Claude is told to write the deck to `./out/<name>.pptx` and to create `./out/` if that directory does not exist. Second, Claude is told to return the relative path in its final message so that the orchestration layer can collect the file.